During a rewrite of a school timetable assistant from Java to C#, a developer reaches the code that handles failed Claude API calls. The three outcomes must survive the move: unknown model, too many requests, and any remaining API failure.

The Anthropic Java and C# SDKs use the same chain shape, most specific exception first and base class last, with different names. The Java version, using classes from `com.anthropic.errors.*`:

```java
catch (NotFoundException e) { /* 404 */ }
catch (RateLimitException e) { /* 429 */ }
catch (AnthropicServiceException e) { /* base class */ }
```

The C# version:

```csharp
catch (AnthropicNotFoundException) { /* 404 */ }
catch (AnthropicRateLimitException) { /* 429 */ }
catch (AnthropicApiException) { /* base class */ }
```

The 404 and 429 classes gain an `Anthropic` prefix in C#. The base class changes name outright, from `AnthropicServiceException` in Java to `AnthropicApiException` in C#.